Legacy artifacts in Claude are artifacts made in a chat before September 16, 2026. The artifact list in a Claude data export leaves them out, just as it leaves out deleted artifacts. A legacy artifact's text is usually in the chat where it was made, so that chat is the place to look for it.